Announce-once-then-delta is how a Claude API application supplies session facts, such as the working directory or date, under preserved thinking. The facts are stated a single time, in the first user turn or in a `role: "system"` message appended after it. A later change goes out only as a new appended message that says what changed:

```json
{"role": "system", "content": "Primary working directory: /repo/worktrees/x (was /repo)"}
```

Earlier messages stay untouched, so thinking blocks remain valid on models such as Claude Fable 5.2 and Opus 5.5+, which check them against everything sent before.